**The resumption token is only part of the saved state**

A resumption token, returned in `stop_details.resumption` by Resumable Messages (Claude API beta, header `resumption-2026-10-08`), lets a later request continue a paused turn. It expires after 24 hours, and it isn't sufficient alone. An application that plans to resume later stores four things:

- the request
- the complete blocks of the turn
- the latest `container` ID, if there is one
- the last token

A saved token without the request and blocks leaves the application unable to build the resuming request.